**Turning peak accessibility into gene-level scores**

A scATAC-seq matrix has peaks as features, and gene activity scores restate it per gene. This needs peak-gene annotations in the form of a dict from peak to gene. A gene's score in a cell is the summed accessibility of all peaks mapped to it, where `peak_idx` holds those peaks' column positions and `i` is the gene's column:

```python
gene_matrix[:, i] = np.array(adata.X[:, peak_idx].sum(axis=1)).flatten()
```

The scores come back as a new AnnData holding a sparse cells-by-genes `csr_matrix`, with the input's `obs` copied over. In Anthropic's bio-research plugin, the scvi-tools skill's PeakVI reference implements this as `compute_gene_activity(adata, peak_gene_map)`.